Three kinds of prompt content get three kinds of formatting in Anthropic's Python insurance chatbot for the Claude API. Conduct rules (`ADDITIONAL_GUARDRAILS`) are an untagged numbered list after the line "Please adhere to the following guardrails:". Sample conversations (`EXAMPLES`) each sit in their own numbered tags, `<example 1>` up to `<example 5>`. Facts about the company and its products, as in this shortened `STATIC_CAR_INSURANCE`, are the only content wrapped in `<static_context>`:

```python
STATIC_CAR_INSURANCE = """
<static_context>
Optional coverages include:
- Rental car reimbursement
- Roadside assistance
- New car replacement
</static_context>
"""
```